While drafting a briefing for his firm's partners, a legal operations manager wants to name well-known companies that Anthropic itself puts forward as Claude users, ideally one from law and one from a consumer business.

Two such names are featured on Anthropic's customer stories page, claude.com/customers: T-Mobile and Harvey. Each is presented in a paired line. The first reads, "Over 140 million customers count on T-Mobile," followed by "T-Mobile counts on Claude." The second says, "The world's top lawyers count on Harvey," followed by "Harvey counts on Claude." Harvey gives him the legal example and T-Mobile the consumer one. When he quotes the figure of over 140 million customers or the description of Harvey's users as the world's top lawyers, he should attribute both to Anthropic's page, since those are its claims.